A regulatory affairs specialist at a small device company has the objectives and intervention details of her trial drafted. She still has to describe how sites will be checked, how quality will be kept up and how data and records will be handled, and she wants to know how much a drafting tool will produce for each topic.

The clinical-trial-protocol skill, in Anthropic's GitHub repository anthropics/healthcare, covers these topics in Step 4. Its reference file `04-protocol-operations.md` tells Claude to write Section 10.7 Clinical Monitoring (about 40 lines), Section 10.8 Quality Assurance and Quality Control (about 40 lines) and Section 10.9 Data Handling and Record Keeping (about 60 lines).

The skill's README says the resulting protocols are preliminary only and require professional consultation. They are not an official FDA or IRB determination or approval, and they do not replace professional biostatistician review, FDA Pre-Submission meetings or legal review.